After every session, Tomás used to open his home folder and hand-delete both the saved conversation and the prompts he had typed into Claude Code. He wanted the files never to be written at all.

The `CLAUDE_CODE_SKIP_PROMPT_HISTORY` environment variable does this. When it is set, Claude Code skips writing transcripts, the plaintext records of each session, and it also skips prompt history. It works across all three kinds of session: interactive, `claude -p`, and the Agent SDK. That breadth suits Tomás, who works interactively and also runs `-p` jobs.

Setting the variable does not leave the disk untouched. Some session files are still saved, such as debug logs while debug logging is on. If Tomás turns on debug logging to chase a problem, those logs will be written even with the variable in place.